Claude Platform on AWS lists 15 models for programmatic tool calling in the Messages API, the fewest among the four supported platforms. The feature lets Claude run code in a code execution container that calls your tools. Its AWS list holds Claude Fable 5.2, 5.1, and 5; Claude Opus 5.6, 5.5, 5, 4.8, 4.7, 4.6, and 4.5; Claude Sonnet 5.6, 5.5, 5, and 4.6; and Claude Haiku 5.5. No Claude Mythos model is on it.